Workspace upkeep on Claude Platform involves three practices. Spend and rate limits are configured to prevent unexpected costs and to distribute resources fairly. Workspace membership is reviewed periodically so that only appropriate users have access. Consumption at the workspace level is tracked with the Usage and Cost Analytics API, which reports usage and costs by workspace.